# Two sets of license terms in the Claude Managed Agents assistant-ui quickstart

The quickstart at `managed-agents/assistant-ui` in the anthropics/claude-quickstarts GitHub repository pairs an assistant-ui chat frontend with a Claude Managed Agents backend. Its NOTICE.md divides the code into two groups, and each group has a different licensing basis.

| | Bundled assistant-ui components | The quickstart's own code |
|---|---|---|
| Origin | Third-party components copied into the app | Code belonging to the quickstart |
| License | MIT license | The license at the root of anthropics/claude-quickstarts |
| Where the terms are found | Full text reproduced in NOTICE.md, copyright (c) 2025 AgentbaseAI Inc. | The repository root |

NOTICE.md names `app/`, `lib/`, `setup/` and `components/tool-uis/` as the quickstart's own code. One file needs attention when reading that list. Although `lib/` appears there, `lib/utils.ts` is listed by name among the MIT-licensed assistant-ui components.

## What the MIT text says

For the assistant-ui side, the terms fall into three parts.

**Grant.** Any person who obtains a copy may, free of charge, use, copy, modify, merge, publish, distribute, sublicense and sell copies of the software.

**Condition.** The copyright notice and the permission notice "shall be included in all copies or substantial portions of the Software."

**Disclaimer.** The software comes "as is", without warranty of any kind, express or implied, including the warranties of merchantability, fitness for a particular purpose and noninfringement. The authors or copyright holders are not liable for any claim, damages or other liability.

NOTICE.md does not restate terms for the quickstart's own code and points to the repository's root license for them.